Arjun manages accounts for a platform whose business customers keep asking where their applications to Anthropic stand. He has been collecting answers by email and wants his software to look them up.

The Claude API's beta user profiles report this in `programs`, a field of the `BetaUserProfile` object that represents one end customer. It gives the profile's standing in each Anthropic program: `programs.cyber` covers the Cyber Verification Program, and `programs.efs` covers Enterprise Frontier Safeguards. Either one can be `null`.

Whether the field appears depends on headers. It is present when the request sends no user-profiles beta header. It is absent under `user-profiles-2026-09-04` and earlier beta headers, which serve `trust_grants` instead. If Arjun's responses contain `trust_grants` and no `programs`, his client is still sending one of those headers and should stop sending it.